# Decision Guide: Inspecting Claude Content for Sensitive Data and Attacks

Several security vendors use the Claude Compliance API, through which outside platforms monitor Claude activity, to examine what passes through Claude. The API provides conversation content (chats, uploaded files, and projects) for Claude Enterprise. It does not provide prompts or model responses for Claude Platform. Match your question to the integration below.

**"What sensitive data is already in our conversations and files?"**
Choose Teleskope. It scans Claude Enterprise conversations and files for sensitive data that is already present, so a security team can find exposure, investigate it, and enforce its data security policies.

**"Can we detect exposure and also get output ready for an audit?"**
Look at Strac, which detects sensitive-data exposure, monitors usage, and generates audit-ready security insights.

**"Can the policies we wrote for other systems apply to Claude too?"**
Trellix fits this case. Its Data Security Engine checks all chat content, artifacts, and responses against customer-defined privacy policies, then creates detection and audit events in Trellix Helix. Patterns and policies that a customer defined for endpoint, server, and collaboration software carry over to Claude.

**"Can content findings join our other security signals?"**
TrendAI collects and monitors Claude chat activity automatically and scans it for prompt injection, harmful content, and sensitive-data leakage. It correlates the results with broader signals through SIEM (security information and event management) and XDR (extended detection and response).

**"Do we need real-time coverage of Claude Code as well as chat?"**
Straiker provides real-time security for Claude Enterprise. It detects prompt injection, data exfiltration, and agentic misuse across Claude chat and Claude Code, and it puts visibility, enforcement, and forensic investigation in one platform.